**Q: Can `Messages` just be a list of strings in the Claude Go SDK? I tried `[]string{"hello"}`.**

No. In the Claude API Go SDK, the `Messages` field of `anthropic.MessageNewParams` has the type `[]anthropic.MessageParam`, so each element is a message rather than a bare string.

A plain-text user turn takes two helpers, one inside the other. `anthropic.NewTextBlock` wraps your text in a text block, and `anthropic.NewUserMessage` wraps that block in a message from the user. The result goes into the slice:

```go
params := anthropic.MessageNewParams{
    Model:     "claude-opus-5-6",
    MaxTokens: 16000,
    Messages: []anthropic.MessageParam{
        anthropic.NewUserMessage(anthropic.NewTextBlock("What is the capital of France?")),
    },
}
```

That `params` value is what you hand to `client.Messages.New` after the context argument.